Developers used to `client.beta.sessions.create` in Python or TypeScript, or `client.Beta.Sessions.New` in Go, may expect the same verb one level down for session resources. Managed Agents (beta) breaks the pattern there: session resources have no `create`, and the Go SDK has no `New` for them. Giving a session a resource is done with `add`, written `client.beta.sessions.resources.add` in Python and TypeScript and `client.Beta.Sessions.Resources.Add` in Go.